Skipped passes, waived checks and untriggered defaults all leave a written trace in a migration run with the Claude Code Migration Kit. Each such departure from the documented process is recorded as a single table row under the columns ID, Date, Deviation and Sanctioned by, with identifiers in the style of `DEV-001`. The row says when it happened, what was skipped or waived, and who approved it. This table is the deviation log, section 7 of the rulebook template `templates/RULEBOOK.md`.